`injection_location` is optional in an API create request for a Claude Managed Agents environment-variable vault credential, and omitting it yields the widest result: the secret is substituted into both headers and bodies. Supplying the object changes the default, so that each field missing from it becomes `false`.

| Sent on create | `header` | `body` |
|---|---|---|
| Field omitted | enabled | enabled |
| `{"header": true}` | enabled | disabled |

A header-only credential therefore needs no explicit `"body": false`.